Finishing admin work in the Claude `ant` CLI leaves things to reverse. The shell's variables are reset by closing it, or by unsetting `ANTHROPIC_AUTH_TOKEN` and restoring `ANTHROPIC_API_KEY` where you use one. The admin profile also shouldn't remain active. When it is your only profile, `ant auth logout --all` revokes the tokens and removes every profile and credential. Otherwise, reactivate the previous profile, with `ant profile activate default` if that was `default`. Switching leaves the admin credential on disk, so to revoke and delete it, optionally run `ant auth logout --profile admin`.